**I'm new to the Compliance API and designing a table for Activity Feed entries. Which columns can I count on?**

Each entry in the response's `data` array is an Activity object, and all of them share six top-level fields:

- `id`: a string that uniquely identifies the activity.
- `created_at`: the time it occurred, as an RFC 3339 string.
- `organization_id` and `organization_uuid`: the organization scope, each a string or null.
- `actor`: who or what performed it.
- `type`: the kind of activity, such as `claude_chat_created`.

Beyond those, an activity carries fields specific to its type. Chat events include `claude_chat_id`, for instance, and file events include `claude_file_id`. Your schema therefore needs room for fields that differ from one activity type to another.